**Silent SSO on first run of the Claude Office add-in**

Silent SSO, the sign-in path that needs no interactive popup, can fail on the Claude Office add-in's first run and be followed by an interactive popup that works. The debug command of Anthropic's claude-for-msft-365-install plugin describes this sequence as expected before a service principal exists in the tenant. Once admin consent is granted, the silent path succeeds.